**Q: I finished the Claude Agent SDK quickstart and my agent fixed the bugs in `utils.py`. Do I need to build a new agent for a different job?**

No. Keep the same script and change only the `prompt`, the text that tells Claude what you want done. Claude figures out which tools to use based on the task. Three prompts to try on the same file:

* `"Add docstrings to all functions in utils.py"`
* `"Add type hints to all functions in utils.py"`
* `"Create a README.md documenting the functions in utils.py"`

In Python, inside your async function, the first looks like this:

```python
async for message in query(
    prompt="Add docstrings to all functions in utils.py",
    options=ClaudeAgentOptions(
        allowed_tools=["Read", "Glob"],
        permission_mode="acceptEdits",
    ),
):
    print(message)
```

The TypeScript SDK works the same way: replace the `prompt` string passed to `query`.